Plant tags at a garden nursery are written by Claude Sonnet 4.5. The request builder turns randomness down, types the first words of the reply itself, and attaches opt-in headers nobody remembers adding. After the switch to Claude Sonnet 5.6, errors come back.

Sampling parameters and prefill both return errors on Claude Sonnet 5.6, and the cleanup depends on the starting model:

| Step | Starting models |
| --- | --- |
| Remove sampling parameters such as `temperature` | Claude Sonnet 4.6, Claude Sonnet 4.5, Claude Sonnet 4, Claude Haiku 4.5 |
| Replace assistant prefills, remove unneeded beta headers, check tool input parsing | Claude Sonnet 4.5, Claude Sonnet 4, Claude Haiku 4.5 |

The nursery does all four. A prefill is the reply opening that its code supplies. Headers to remove include `context-1m-2025-08-07` and `interleaved-thinking-2025-05-14`.